The `field` key inside a hookify rule condition names the piece of data to check, and its values depend on the rule's event type. In Anthropic's hookify plugin, bash events use `command`. File events offer four options: `file_path`, `new_text`, `old_text` and `content`. Rules on prompt events can check `user_prompt`, as the writing-hookify-rules skill's prompt example does.

```yaml
event: prompt
conditions:
  - field: user_prompt
    operator: contains
    pattern: deploy to production
```